**Migration walkthrough: a Claude Sonnet 5 document assistant, request and response sides**

Consider a Python Messages API service that drafts documents over several turns, with thinking switched off:

```python
client.messages.create(
    model="claude-sonnet-5",
    max_tokens=4096,
    thinking={"type": "disabled"},
    output_config={"effort": "high"},
    messages=[{"role": "user", "content": "..."}],
)
```

**Request side.** Besides the model ID, three values change for Claude Sonnet 5.6. The thinking type becomes `"adaptive"`, meaning the model determines when and how much to think, and omitting the field is equally valid. Effort starts at `low`. The output limit grows, because thinking uses output tokens: document, coding and agent work needs about 16,000 more at `low` effort, which takes 4,096 to roughly 20,000. Classifiers and chat or support need only about 1,024 more. Java and PHP name the limit `maxTokens`, while C# and Go use `MaxTokens`. A Claude Sonnet 5.5 request with `{"type": "between_tools"}` converts in the same way.

**Response side.** The handler checks the stop reason and prints only text blocks, since `thinking` blocks can be present:

```python
client = anthropic.Anthropic()

response = client.messages.create(
    model="claude-sonnet-5-6",
    max_tokens=20000,
    thinking={"type": "adaptive"},
    output_config={"effort": "low"},
    messages=[{"role": "user", "content": "..."}],
)

print(f"Stop reason: {response.stop_reason}")
for block in response.content:
    if block.type == "text":
        print(block.text)
```

A limit of 20,000 needs no streaming. Had the service started at 8,192, the new total of about 24,000 would be greater than 21,333, and the SDK would require a streamed response.

**Later turns.** Once the service sends thinking blocks back to Claude Sonnet 5.6, whatever comes before them has to stay untouched. Replacing an old draft inside an earlier turn can produce a 400 error.